**Trying a newer Claude model on two files before touching the rest**

*I want to upgrade cautiously: our API handler and worker first, everything else later. Can the `claude-api` skill in Claude Code do a partial migration?*

It can. The `migrate` subcommand of the `claude-api` skill moves code to a newer Claude model, and you limit it by naming the scope in the prompt. For specific files:

```text
/claude-api migrate apps/api.py and apps/worker.py to the latest Claude Opus model
```

A single directory works the same way:

```text
/claude-api migrate everything under src/ to the latest Claude Opus model
```

When you're ready for the full codebase, run:

```text
/claude-api migrate this project to the latest Claude Opus model
```